A recruiter keeps getting sales calls from the same number on her own Zoom Phone line. Her colleagues are unaffected, so the helpdesk engineer wants to stop the caller for her line alone.

The Zoom Phone API manages an extension's inbound block rules with three methods on one path:

```
GET    /phone/extension/{extensionId}/inbound_blocked/rules   ListExtensionLevelInboundBlockRules
POST   /phone/extension/{extensionId}/inbound_blocked/rules   AddExtensiontLevelInboundBlockRules
DELETE /phone/extension/{extensionId}/inbound_blocked/rules   DeleteExtensiontLevelInboundBlockRules
```

He adds a rule with POST using her `extensionId`, reviews her rules with GET and deletes a rule with DELETE. The spelling of the operation IDs needs care. In the Phone reference of the partner-built Zoom plugin (anthropics/knowledge-work-plugins), the add and delete IDs are written "Extensiont", with an extra "t", while the list ID is written "Extension". The three operations belong to the Inbound Blocked List tag.